**I always pictured the next stage of AI at work as each employee getting superpowers from a better assistant. Is that what Claude Academy means by multiplayer AI?**

Not really. The Claude Academy course "Building Effective Human Agent Teams (Beta)" says the shift looks a lot less like "donning an AI super suit" and more like building a human-agent team. According to the course, many teams are moving from single-player AI, where AI is a trusty assistant that helps with tasks, to multiplayer AI as agents become more capable. It also states that building such a team requires intention and skill, and it sets out to help you prepare your team for the move.